A new chief investment officer at a pension fund is tired of opening one system for market prices, another for index figures and a third for the fund's own holdings. She wants to know whether any tool that works with Claude is built for institutions like hers.

Omega Point has a listing on the Claude marketplace that addresses this audience. There, Omega Point describes itself as "the AI-native investment intelligence platform for hedge funds, asset managers, and allocators." Its stated purpose is to turn market, index and portfolio data into decisions, with institutional risk, performance and factor analytics in one place. A pension fund that allocates capital fits the third group Omega Point names. She can connect it through the listing's "Add to Claude" link, and she will need an Omega Point account to use it.